Communicate and Mitigate are the second and third phases of the four-phase workflow in the incident-response skill, part of Anthropic's Engineering plugin. Phase 2, Communicate, covers drafting an internal status update, drafting customer communication if it is needed, and setting up a war room and a cadence. Phase 3, Mitigate, covers documenting the mitigation steps taken, tracking a timeline of events, and confirming resolution.